Font sizes of 14 for titles, 12 for axes and 10 for labels, a figure 10 wide by 6 high, and a resolution of 300 DPI are the global settings for charts in an initiating-coverage report. They are declared as constants after two calls that choose the style and palette, with matplotlib.pyplot imported as `plt` and seaborn as `sns`:

```python
# Set global style
plt.style.use('seaborn-v0_8-darkgrid')
sns.set_palette("husl")

# Global settings
DPI = 300
FIGURE_WIDTH = 10
FIGURE_HEIGHT = 6
TITLE_FONT_SIZE = 14
AXIS_FONT_SIZE = 12
LABEL_FONT_SIZE = 10
```

These lines close the script header that Task 4 of the initiating-coverage skill in `anthropics/financial-services` prescribes.